**Q: Quickest way to see an OpenShell sandbox's policy from the terminal?**

NVIDIA OpenShell's CLI has three commands for this, and the OpenShell quickstart for Claude Managed Agents runs them on the host machine. Here `$sandbox` is a shell variable holding the sandbox's name:

```sh
openshell policy --help
openshell sandbox get "$sandbox" --policy-only
openshell policy list "$sandbox"
```

The first lists the policy subcommands, which are set, update, get, list and delete. To see the policy that a sandbox has right now, use the second. The third shows that sandbox's policy revisions and whether each one loaded.